**"Create both containers again": the step that loads new TLS files**

Creating both containers again is what makes an added Docker Compose host of a Claude Enterprise MCP tunnel use a new certificate. A running proxy doesn't see a file that `mv` or `install` replaced. Before this step, copy `data/tls.crt` and `data/tls.key` from the first host, give both owner `65532` and mode `0600`, and delete any transfer copy. Update one added host at a time, after each renewal or new certificate authority (CA).